A thinking block that the Claude API drops adds nothing to the token total reported for a conversation. Suppose your code adds a `system` prompt partway through a conversation with `claude-opus-5-6` and sends `prefix_mismatch_behavior` as `"drop_block"` under the beta `thinking-binding-controls-2026-08-01`. The earlier thinking blocks no longer match the content ahead of them, so they're dropped. Excluding such blocks from the total is how token counting works on the Claude API.